**Telling whether a Bedrock agent has been changed since creation**

An agent in Claude Managed Agents on Amazon Bedrock (beta) keeps a counter that goes up when an update changes it. A freshly created agent shows 1, and a higher number means that at least one update has modified the agent. The counter is an int32 that reports the current version, and the agent object exposes it in the field called `version`.